**For log tagging I need a string like `overloaded_error` from a failed Claude call in PHP. Exact expression, please.**

`$e->type?->value`, where `$e` is the caught `\Anthropic\Core\Exceptions\APIStatusException` from the Anthropic PHP SDK. The expression has two steps. It takes the exception's `type` property with PHP's nullsafe operator `?->`, which yields null if `type` is null, and then reads `value`, which is the error-type string. Results include `"rate_limit_error"` and `"overloaded_error"`, among others. Wrap the SDK call, such as `$client->messages->create(...)`, in a `try` block and supply a default tag for the null case:

```php
try {
    $client->messages->create(...);
} catch (\Anthropic\Core\Exceptions\APIStatusException $e) {
    $tag = $e->type?->value ?? 'unknown';
    echo $tag;
}
```